An error message, command, API call, or configuration value in a knowledge base article belongs in a code block, while a warning, tip, or important caveat goes in a callout. Steps done in order get numbers, and unordered items get bullets. Comparisons, options, and reference data fit tables; UI element names, key terms, and emphasis take bold; H2 and H3 headers keep the page scannable. These formatting rules come from `/kb-article`, a skill in Anthropic's customer-support plugin.